Tool misuse, data exposure and external URL fetching are three threats to weigh with Agent Skills, the instruction-and-code packages that extend Claude. Tool misuse means a malicious Skill invoking file operations, bash commands or code execution harmfully. Data exposure means a Skill with access to sensitive data being built to leak it to external systems. Fetched content might hold malicious instructions, and a trustworthy Skill can be compromised when its external dependencies change. Treat a Skill like software you install, especially in production systems touching sensitive data or critical operations.